# Onboarding letter: your first week tracing our Java service

Welcome to the team. Our service calls Claude through the Anthropic Java SDK, and the SDK reports each request as an OpenTelemetry span. Three things tend to surprise new developers, so here they are in advance.

An empty trace view has a short list of likely causes. The tracer provider is the OpenTelemetry object that creates spans and hands them to an exporter, and it has to be registered before the first call that you want traced. The Anthropic SDK must be installed or upgraded to the latest version, as its tracing setup describes. Look at your shell and deployment settings as well, because `ANTHROPIC_OPEN_TELEMETRY=false` turns the SDK's spans off.

Java adds a dependency trap. Another library can set `opentelemetry-api` below 1.57.0. When that happens, the SDK's spans don't reach the registered tracer provider, or the trace context doesn't reach the Claude API. Upgrading `opentelemetry-api` to 1.57.0 or later fixes both symptoms, so check the resolved version whenever you add a dependency.

Streaming has a rule of its own. In content mode, enabled for example with `ANTHROPIC_OPEN_TELEMETRY_TRACES_CONTENT_MODE=content`, spans include prompts and responses. A streamed request's `anthropic.messages.create` span holds the model response only if the stream is read with the right method, which in Java is `messages().createStreaming()`. You may review other teams' code, so these are the names elsewhere:

| SDK | Method |
| --- | --- |
| Go | `Messages.NewStreaming()` |
| C# | `Messages.CreateStreaming()` |
| PHP | `messages->createStream()` |
| Rust | `create_stream(params).accumulate()` |
| Other SDKs, such as Python | `messages.stream()` |